Working well with AI takes four distinct skills: choosing which work to share with it, communicating with it effectively, evaluating what it produces and how it behaves, and keeping the collaboration responsible. Claude Academy's course "AI Fluency: Framework and Foundations" names these skills, in that order, Delegation, Description, Discernment, and Diligence. Together the four are called the 4Ds, and they are the core competencies of the AI Fluency Framework.